A slider from 1 to 10 controls "thoroughness" in the prototype of a chess-coaching app, and the developer needs to translate its position into something Claude Managed Agents understands.

The matching setting is `effort`, placed in the agent's `model` object. It uses named levels, and there are five: `low`, `medium`, `high`, `xhigh` and `max`. Five labeled stops fit better than ten numbers. A level can be a plain string or an object with a `type` field, so these two `model` values ask for the same level:

```json
{"id": "claude-opus-5-6", "effort": "high"}
```

```json
{"id": "claude-opus-5-6", "effort": {"type": "high"}}
```

A model may not support all five levels. If the slider feeds a per-session `model` override, an unsupported level returns a 400, and an override without `effort` runs at that model's default level.